A nonprofit director, Amara, keeps retyping the same preferences when she asks Claude Cowork for her morning briefing: grant deadlines come first, the noisy social channels should be ignored, and the writing should be blunt. On the days she forgets, the briefing comes back cluttered.

A project keeps those preferences in place. In the "Daily bookends" workflow, the morning briefings and evening wraps are written to a working folder named Daily. Amara creates that folder, points Claude Cowork at it, and then creates a project from the folder. Her priorities, her mute list and her tone stay attached to the briefings and wraps from then on. The example Daily folder for this workflow holds a priorities.md file next to the dated briefing files.